A roofing company's office manager wants a prospect list without the dead ends, plus a note of where each prospect came from and when it was entered. He needs the right field names for whichever system is connected.

Anthropic's Small Business plugin lists them in the CRM field mapping of `crm-of-record.md`. Lead status is `hs_lead_status` in HubSpot, excluding `Unqualified`; `Status` in Salesforce, excluding the org's unqualified values; and `Lead_Status` in Zoho CRM, excluding `Not Qualified` / `Junk Lead`.

Where a lead came from is `hs_analytics_source` in HubSpot, `LeadSource` in Salesforce and `Lead_Source` in Zoho CRM. The creation date is `createdate`, `CreatedDate` and `Created_Time` in the same order. If his company runs Zoho CRM, the skill drops leads marked `Not Qualified` or `Junk Lead` and reads `Lead_Source` and `Created_Time` for the rest. The same file warns that a creation date can be an import stamp.